An operations coordinator, Hana, has two jobs that Claude runs on a schedule. One of them reads a spreadsheet saved on her laptop. She hears that her company is merging chat and Cowork and blocks out a morning to rebuild her whole setup.

That rebuild isn't needed. When a Claude Enterprise organization moves to unified Claude, the single experience that combines chat and Cowork, connectors, skills and plugins carry over. Most scheduled tasks keep running with no changes.

Two exceptions involve her own machine. Some local tools need the Claude desktop app open on her computer. And a scheduled task that uses files or tools on a computer needs that computer on and the Claude desktop app open. For the spreadsheet job, Hana leaves the laptop powered on with the desktop app open when the task is due to run.